**Halfway through a conversation I switched thinking off to save money. That means the earlier thinking stops costing me anything, right?**

Not necessarily. With thinking off, thinking blocks from earlier turns can still stay in Claude's context, and the Claude API bills them as input. The setting you send now doesn't by itself remove blocks that are already in the history. Which blocks stay is set by the model's default (Claude Opus 5.5, for instance, keeps thinking from all earlier turns), and thinking block clearing can change that default. Blocks can also leave the context for other reasons: one can be dropped after you switch models or edit the conversation history, according to the rules of preserved thinking.